Sofia leaves Claude Code running in auto mode on a long refactor. Now and then auto mode refuses a tool call that she considers fine for her project, and she returns to tell the model by hand that it can try again.

The `PermissionDenied` hook event lets a script handle this. A hook is a handler that Claude Code executes automatically at a lifecycle point, and this event fires when auto mode denies a tool call, including denials that come without a classifier verdict. Her handler inspects the JSON input, and when a second attempt is acceptable, it returns JSON with `hookSpecificOutput.retry: true`. That tells the model it may retry the denied tool call.

There is one limit. Claude Code ignores `retry` when the classifier produced no verdict. In those cases her hook still fires and can log the denial, but the retry signal has no effect.